**Step-by-step build: assembling a Claude Managed Agents client in Python, one call at a time**

Three stages make up the Python SDK program that stands in for a Messages API agent loop on Claude Managed Agents (beta). The snippets assume that `client`, a `task` string and an `environment` object already exist.

**Stage 1: define the agent.** `client.beta.agents.create()` returns an object whose `id` and `version` the next stage needs.

```python
agent = client.beta.agents.create(
    name="Task Runner",
    model="claude-opus-5-6",
    tools=[{"type": "agent_toolset_20260401"}],
)
```

**Stage 2: start a session.** The call names the agent by ID and by version, and it names the environment separately through `environment_id`.

```python
session = client.beta.sessions.create(
    agent={"type": "agent", "id": agent.id, "version": agent.version},
    environment_id=environment.id,
)
```

**Stage 3: stream and send.** Communication with the session consists of events in both directions. This example opens the stream with `client.beta.sessions.events.stream()` first and delivers the task from inside the `with` block.

```python
with client.beta.sessions.events.stream(session.id) as stream:
    client.beta.sessions.events.send(
        session.id,
        events=[{"type": "user.message", "content": [{"type": "text", "text": task}]}],
    )
    for event in stream:
        if event.type == "session.status_idle":
            break
```

The task is wrapped twice: the string sits in a `text` content block, and that block sits in the `content` list of a `user.message` event. The event itself is one item in the `events` list.

The exit test is the last piece. A Messages API loop stops when a response satisfies `response.stop_reason == "end_turn"`. Here the client iterates over the stream and leaves once an event's type is `session.status_idle`, which the session emits when the agent has nothing more to do.